The alias `claude-opus-4-5` (full ID `claude-opus-4-5-20251101`) belongs to Claude Opus 4.5, which is deprecated, meaning that it is retiring soon. Its retirement date is January 22, 2027 on the Claude API, Claude Platform on AWS, Claude Models on Google Cloud (Anthropic managed) and Microsoft Foundry. Amazon Bedrock and Claude Models on Google Cloud (Google managed) set their own schedules. The suggested model to move to is `claude-opus-5-6`.